**Round 2's improvement looks too good and I don't trust it. Is there a place to flag that so it stays with the round?**

Use the `suspicious` field of that variant's `summary.json`. When hill-climbing a Claude-powered app against an eval, each variant directory (`baseline/`, `v1/`, `v2/`) can have this file as a header for the report:

```json
{ "description": "Enable web_search tool",
  "target": "system_prompt",
  "suspicious": "val lift not replicated on a second seed" }
```

Every field is optional. If you set `target`, it must be `system_prompt`, `skill`, `tools` or `code`. Leave averages and other aggregate statistics out of the file, because the report recomputes them from `results.jsonl`.